# Pre-release checklist: which SDK version do these `Query` methods need?

Many methods on the TypeScript Agent SDK's `Query` object, the value returned by `query()`, have a minimum release. Check each one that the application calls against the installed version of `@anthropic-ai/claude-agent-sdk`.

- [ ] **v0.2.83: `seedReadState(path, mtime)`.** Records a file as already read, which keeps a later Edit from failing with `File has not been read yet`.
- [ ] **v0.2.85: `reloadPlugins(options?)`.** Picks up plugins installed or edited mid-session and lists the session's commands, subagents, plugins and MCP server status.
- [ ] **v0.2.139: `backgroundTasks(toolUseId?)`.** Sends the running Bash commands and subagents that the turn is waiting on to the background, matching Ctrl+B in the interactive terminal. Its counterpart, `stopTask(taskId)`, stops a running background task by ID.
- [ ] **v0.3.163: `reloadSkills()`.** Reloads skills from disk and lists those now available.
- [ ] **v0.3.257: the `detail` option of `getContextUsage(opts?)`.** The method returns an `SDKControlGetContextUsageResponse` with context window usage by category, skill and tool. The default `detail` includes the data behind the interactive `/context` command, computed with token-counting API requests that stay out of the message stream.
- [ ] **v0.3.261: `reloadOutputStyles()`.** Re-reads output styles from disk and lists the style names.
- [ ] **v0.3.268 and v0.3.301: `reloadPlugins()` options.** `holdOnCacheImpact` requires the first version or later, and `addPlugins` requires the second or later.

An application that reloads plugins with `addPlugins` therefore needs v0.3.301, even though the method itself dates from v0.2.85.

One item concerns removal instead of a minimum:

- [ ] **`setMaxThinkingTokens()` is deprecated.** It changes the maximum thinking tokens, and the `thinking` option is its replacement. In remaining code, a `null` argument cancels earlier calls and restores whichever `thinking` or `maxThinkingTokens` option the session started with.